**Q: Where do I put `cache_control` when the tool entry is generated by the browser toolset class?**

Use the `toolConfigs` option. The beta browser toolset (`browser_toolset_20260801`) in the Anthropic TypeScript SDK is declared as a single `tools[]` entry, and `toolConfigs` supplies other fields of that entry:

```ts
const browser = new MyBrowser(backend, {
  toolConfigs: { cache_control: { type: 'ephemeral' } },
});
```

`MyBrowser` stands for your driver subclass and `backend` for whatever reaches your browser. If you omit `toolConfigs`, no such extra fields are sent. It is separate from `configs`, which turns individual member tools on or off.